Sofia teaches a programming course and gave her demo agent a very short leash so that it would finish quickly in class. Asked to repair some failing tests, it ran them, opened the files and quit without changing a line.

Her setting in the Claude Agent SDK explains it:

```
max_turns=2
```

The `max_turns` / `maxTurns` option caps the agent loop's turns, each turn being one pass through the loop. In a session where turn 1 runs the tests with `Bash`, turn 2 reads the files with `Read` and turn 3 changes the code with `Edit`, a cap of 2 stops the loop before the edit step. The run ends with a `ResultMessage` of subtype `error_max_turns` and no final response. Completing this session takes four turns: three with tool calls and one for the closing text.